**Late MCP hookup, conversation already running. What do I send?**

If you connect the server through the Claude API's MCP connector, define the server's `mcp_toolset` in a `tool_addition` block, the system message block that offers tools partway through a conversation. The request needs two beta headers:

- `inline-tools-2026-09-15`
- one of `mcp-client-2026-09-15` or `mcp-client-2026-11-21`

Appending the toolset this way adds the update at the end of the conversation. That matters on Claude models with preserved thinking, where changing `tools` can make later thinking invalid and lead to a 400 error. These are beta headers, so confirm that your platform supports adding an MCP server mid-conversation.